**Startup check of the file store (self-hosted Claude Managed Agents)**

The startup check is a short test that every self-hosted Claude Managed Agents server runs against its file store, the bucket or directory behind the preview Files API. As the server boots, it writes an object, reads it, and deletes it. Success is logged this way:

```text
the file store works: the server wrote, read and deleted an object
```

Failure is logged as `the file store failed its check`, and the cause appears in the `error` field of that same line.